**Do I have to read the bytes myself, or open a stream, before uploading a file for a Claude Managed Agents session in Java?**

Neither step is needed. The `.file(...)` method of `FileUploadParams.builder()` in the Anthropic Java SDK takes a `java.nio.file.Path` as it is:

```java
import com.anthropic.models.beta.files.FileUploadParams;
import java.nio.file.Path;

var file = client.beta().files().upload(FileUploadParams.builder()
    .file(Path.of("data.csv"))
    .build());
System.out.println("File ID: " + file.id());
```

The upload call sits in the beta namespace and gives back a file object. Keep its `id()`. A session resource, meaning something attached to a session, points at the upload by that value, which you set with `.fileId(file.id())` on a `BetaManagedAgentsFileResourceParams` builder.